Engineering teams have norms like code review, and Thomson Reuters CTO Joel Hron thinks the same idea applies to agentic AI for other staff. He wants shared plugins, standard workflows for common tasks and a means of spreading "how we work" patterns company-wide, so that skills learned one person at a time become reusable internal capabilities. Hron named that shift as the largest untapped opportunity for Anthropic's Cowork at his company.